Domain for Anything by WeInc is a Claude marketplace plugin that works from a plain request in chat, such as "point acme.com to my Linktree". According to WeInc's listing, Claude sets it up in seconds. WeInc issues the secure https certificate for the domain and hands the user the one DNS record they need, which the user then adds at the place where they bought the domain.